**`anthropic::types::messages` and `Client` in the Claude Rust SDK**

`anthropic::types::messages` is the module that supplies the types for a structured outputs request with a raw JSON schema, a request whose response must follow that schema: `JsonOutputFormat`, `MessageCreateParams`, `MessageParam`, `Model` and `OutputConfig`. `Client` is imported from `anthropic` directly. `Client::from_env()?` creates the client, and `client.messages().create(params).await?` sends the finished parameters.

```rust
use anthropic::{
    Client,
    types::messages::{JsonOutputFormat, MessageCreateParams, MessageParam, Model, OutputConfig},
};

// inside an async fn returning anthropic::Result<()>,
// with params built by MessageCreateParams::builder()
let client = Client::from_env()?;
let response = client.messages().create(params).await?;
```